An engineering manager at a school-bus tracking company copies two solve rates into a "which model wins" memo: Claude Opus 5.5 against Claude Fable 5.2, from Anthropic's tests of output caps (token limits per turn). The memo needs the method attached. The results come from about 130 Anthropic-internal repository tasks, run with a plain API agent loop and one attempt per task. Attempts that ended in a safety refusal count as failures. In the Opus 5.5 and Fable 5.2 runs, a turn that reached the cap ended its attempt. Two limits weaken a head-to-head reading: different versions of the grading code scored the two models, and their figures at 64,000 and 128,000 tokens are single runs. For choosing between the models, the manager should run both on the company's own tasks.